**Checking how much a prompt edit saved**

When trimming a prompt for the Claude API, for example by swapping a long system prompt for a lean one, you need a token count on each side of the change. Measure both versions with the same model, tools and messages, then subtract. In Anthropic's Python SDK the call for this is `client.messages.count_tokens`, read through `.input_tokens`; requests containing server tools such as tool search are rejected by it. Below, `client` is an `anthropic.Anthropic()` instance and the capitalized names are your own values:

```python
messages = [{"role": "user", "content": "Review claim CLM-002."}]
before = client.messages.count_tokens(
    model=MODEL, system=SYSTEM_PROMPT, tools=TOOLS, messages=messages
)
after = client.messages.count_tokens(
    model=MODEL, system=SYSTEM_LEAN, tools=TOOLS, messages=messages
)
print(before.input_tokens - after.input_tokens)
```